**Q: URL for updating a telemetry destination on Claude Platform on AWS?**

Send the POST request here:

```
https://aws-external-anthropic.$AWS_REGION.api.aws/v1/organizations/telemetry_destinations/$DESTINATION_ID
```

Your AWS region goes into the hostname, between `aws-external-anthropic.` and `.api.aws`, so set `AWS_REGION` before you build the URL. Everything after the host matches the path on the direct Claude API: `/v1/organizations/telemetry_destinations/` followed by the destination's ID, which has the form `tdst_...`.

This call changes a telemetry destination, the OTLP/HTTP endpoint that receives exported OpenTelemetry spans. It can alter the destination's settings, its state, or the workspaces it covers. On Claude Platform on AWS the request is signed with AWS SigV4, and the body must contain at least one field.